`platform_memory_store_archived` is an activity in the Claude Compliance API feed (`GET /v1/compliance/activities`) recording that an agent memory store was archived. The object is `PlatformMemoryStoreArchived`, and its `memory_store_id` is the tagged memory store ID, such as "memstore_01HX...". An archived store rejects new memory writes and cannot be attached to new sessions. Deletion and redaction remain permitted on it for privacy scrubbing.